To keep an archived copy of a Claude Code transcript each time a session finishes, attach the script to the event itself with a `SessionEnd` hook. The script has to know where the session's transcript file is, and Claude Code supplies that location in the input it hands to hooks. Status line commands are given the same information. In both cases the field to read is `transcript_path`.